**Q: My nightly export of Claude Code usage runs a few minutes after the day closes, and late activity seems short. When should the job run?**

Push it back by more than an hour. Data in the Claude Code Analytics API typically appears within 1 hour of user activity completion, and responses include only data older than 1 hour. Activity that finished in the final stretch of the day is therefore left out of a request made minutes later. The cutoff exists to keep pagination results consistent while you follow `next_page` cursors through a large result set. Since the API's days are UTC days, a job that starts later than 01:00 UTC is a sensible time to fetch the previous day. Note that the 1-hour arrival time is typical rather than guaranteed.